**Four status blocks for External Storage**

Four nested blocks describe the state of an External Storage entry in the Anthropic Terraform provider. Their names are `pending_configuration`, `available`, `active` and `draining`, and each is read-only. A configuration reaches them through the `status` attribute, found on every element of the `items` list that the `anthropic_beta_external_storages` data source returns.